**Domain claiming vs. the connector restriction in Claude Enterprise: same thing?**

They are different. Domain claiming acts on the accounts themselves: it closes existing personal Claude accounts on your organization's domain and lets each person bring what they can into your Enterprise workspace.

"Restrict verified-domain connectors to your enterprise" leaves Claude accounts where they are. It only limits which accounts can make certain connections, so that just the Claude accounts in your Enterprise organization can connect supported connectors, such as Gmail or Slack, using an email address on your verified domains. If you want to restrict new work-account connections without closing anyone's personal Claude account, the connector setting is the one that fits.